**We assumed our team could keep using the older Claude in Slack until we were ready to migrate. Now `@Claude` posts a notice in one channel and says nothing in another. Is it broken?**

That is the expected behavior for the old version. The earlier Claude in Slack is retired, so a workspace or channel still on Legacy receives a notice or no reply in channels instead of answers. In a workspace paired with your Claude organization, an admin fixes this by opening the workspace or channel under **Claude's access > Channels** and setting **Claude Tag version** to **New** on the **Advanced** tab.

Two other cases look similar. A workspace that no organization has paired replies that it isn't set up for Claude Tag. On Enterprise Grid, an earlier install can lose its connection and go silent in every workspace.